Expect `transparency_log_leaf_index` on every Access Transparency event that is dated after your organization's transparency log (beta) was created and that falls within a period of enrollment. Under those conditions, each event is appended to the log before the Compliance API Activity Feed serves it. Should a fault block the feed from obtaining the index, the feed withholds the event for the time being. The event already sits in the log and is not lost. It is served, with its index, when the fault has been remediated.